**A pairing session on adding Claude login to a mobile app**

Two engineers were sketching how their fitness app would sign people in with Claude, a beta feature whose endpoints and parameters can change.

"We already registered an OAuth app for the connector," Priya said. "Do we need a second client ID for the product?"

Tomás said they didn't. One OAuth app serves both the connector and the product. The feature uses Claude Platform OAuth, with Anthropic as the OpenID provider, and each sign-in is an OpenID Connect (OIDC) authorization code flow with Proof Key for Code Exchange (PKCE).

She asked what the login page required. He listed it: add a Claude sign-in button, and for every click send the user to Claude, trade the code that comes back for an ID token, then look up the account or create it.

"So the phone can poll our back end every few seconds until the result shows up."

"That's the part to avoid," Tomás answered. "A mobile app that waits for the sign-in's result must not get it from our back end, by polling or anything like it. Someone else could sign in as our user. The same warning covers desktop and CLI apps."

Priya crossed the loop out and raised another need: checking next month that a user's access hasn't ended. Tomás explained that getting new ID tokens later means asking for offline access. A sign-in that includes it creates a sign-in connection, and either their team or the user can end that connection.